`environments.processWork`, a permission in the `claude.googleapis.com` service, authorizes five actions of a self-hosted sandbox worker on Claude Models on Google Cloud (Anthropic managed). In the order of the routes below, they are polling for work, updating a work item, acknowledging it, sending a heartbeat for it and stopping it:

```
GET  /v1/environments/{environment_id}/work/poll
POST /v1/environments/{environment_id}/work/{work_id}
POST /v1/environments/{environment_id}/work/{work_id}/ack
POST /v1/environments/{environment_id}/work/{work_id}/heartbeat
POST /v1/environments/{environment_id}/work/{work_id}/stop
```

Among the predefined roles, the permission appears in `roles/claude.admin` and `roles/claude.user` only.